A change ticket at a car rental company lists its fallback as "return to the previous Helm release." The change moves a Claude Enterprise MCP tunnel to a new certificate authority (CA) that the team supplies along with its key.

That fallback doesn't work. On Helm, the step that issues a server certificate from the new CA puts the certificate in service, and `helm rollback` doesn't reverse it.

The ticket should describe the actual way back, available while the old CA is active and has more than 90 days left. Set `certificates.caSecret` to the old Secret's name, run setup again with `setup.force=true`, and repeat the certificate check and restart with the old `ca.crt` before anyone revokes the new CA. The team must also add the new CA to the tunnel with an Owner before issuing from it.